A tutoring site has Claude run a student's script and draw a chart, but the app can't tell a crash from a success and never shows the chart. The code execution tool on the Claude API, which lets Claude run Bash commands in a sandboxed container, reports both things in each `bash_code_execution_result`.

The result has four fields. `stdout` holds output from successful execution, and `stderr` holds error messages if execution fails. `return_code` is 0 for success and non-zero for failure, so the app can branch on it. `content` is a list with one entry per file the command left in `$OUTPUT_DIR`, the directory each call gets for returning files. Every entry carries a `file_id`, which the app uses to retrieve the chart with the Files API.

A successful command that left no files returns an empty list:

```json
{
  "type": "bash_code_execution_result",
  "stdout": "done",
  "stderr": "",
  "return_code": 0,
  "content": []
}
```